`CN=MCP Tunnel CA` is the subject name of the dedicated certificate authority (CA) you generate when replacing a self-supplied CA on a Claude Enterprise MCP tunnel. Run the command with OpenSSL 3 in a new, empty directory. It writes `ca.key` and `ca.crt` under `umask 077`, using a `secp384r1` EC key, SHA-384 and a validity of 1825 days.

```bash
(umask 077; openssl req -x509 -newkey ec -pkeyopt ec_paramgen_curve:secp384r1 \
  -pkeyopt ec_param_enc:named_curve -nodes -sha384 -days 1825 -keyout ca.key -out ca.crt \
  -config <(printf '%s\n' '[req]' prompt=no distinguished_name=dn x509_extensions=ca \
    '[dn]' 'CN=MCP Tunnel CA' '[ca]' basicConstraints=critical,CA:TRUE,pathlen:0 \
    keyUsage=critical,keyCertSign,cRLSign subjectKeyIdentifier=hash))
```

Use this CA for that tunnel alone.